Keeping knowledge stored outside Zoom synchronized for Zoom Virtual Agent responses draws on three skills of the partner-built Zoom plugin for Claude, taken in a set order: start with `virtual-agent`, move on to `zoom-rest-api`, and finish with `zoom-oauth`. This sequence is the skill chain given for the Virtual Agent Knowledge Base Sync Pipeline use case in the GitHub repository anthropics/knowledge-work-plugins.